Omar, an analyst at a fund that both buys stocks and bets against them, has a pitch meeting coming up and an empty list. He wants a methodical way to find candidates instead of waiting for inspiration.

Within the Market Researcher plugin on the Claude marketplace, the relevant component is `idea-generation`, which does systematic stock screening and investment idea sourcing. It combines three approaches: quantitative screens, thematic research and pattern recognition. Together they are meant to surface new long ideas (stocks to buy) and short ideas (stocks to bet against), so both sides of Omar's book are in scope. The plugin's listing says to use `idea-generation` when looking for new ideas, which describes his position before the meeting.